A student looking for a saved deck or an exam forecast from Anthropic's claude-for-legal law-student plugin will find them as markdown files in the working directory. Forecasts are versioned by date and filed by class at `exam-forecasts/[class]/forecast-[YYYY-MM-DD].md`. Decks are filed by subject at `flashcards/[subject]/cards.md`. Both paths sit inside the plugin's working folder, which is named `law-student/`.